Collecting event IDs is only part of what the history is for when PHP code reconnects to a Claude Managed Agents session. The listing from `$client->beta->sessions->events->list($session->id)` can also contain a tool call that stopped for approval and never got a decision. You recognize it by three signs together: its permission is `ask`, no confirmation exists for it, and no result exists for it. That call remains paused until it receives `allow` or `deny`, the same answer a paused call gets during live streaming. With nobody watching the run, choose `deny`. The reply is sent as a `ManagedAgentsUserToolConfirmationEventParams` event.